**Q: I assumed Claude Code telemetry could only go to a collector on my own laptop. Is localhost the only option?**

It isn't. `http://localhost:4317` is just the local development case among the common endpoints listed in Kashyap Coimbatore Murali's Claude Code ROI guide (anthropics/claude-code-monitoring-guide). The endpoint is the address Claude Code's OTLP metrics exporter sends to, set through `OTEL_EXPORTER_OTLP_ENDPOINT`. The guide's list is:

- Local development: `http://localhost:4317`
- Kubernetes: `http://otel-collector.monitoring.svc.cluster.local:4317`
- AWS: your Application Load Balancer endpoint
- DataDog: `https://otlp.datadoghq.com`
- Honeycomb: `https://api.honeycomb.io:443`

For AWS the guide gives no fixed URL, since the address is that of your own load balancer. If the destination requires authentication, the guide passes a bearer token through `OTEL_EXPORTER_OTLP_HEADERS`.